A library consortium calls the Claude API over plain HTTP from its cataloguing system, with no SDK, to produce very long annotated bibliographies. Many stop early, and the developer needs a loop that finishes them.

Resumable Messages (beta, header `resumption-2026-10-08`) supports a manual loop. The first request sets `resumption` to type `enabled` and has no token. When the response pauses, it returns a resumption token in `stop_details.resumption`. The developer then sends the same request again with two changes: the complete blocks go in an assistant message, and the token goes in `resumption`. Incomplete blocks are left out.

The resuming request may pause as well. In that case the system adds the newly completed blocks and sends the new token. The loop ends when `stop_reason` is `end_turn`, which signals a finished turn. It also needs an exit for a response that brings no token.